Twelve tools make up the published list for a marketing campaign plugin in the Claude marketplace. Four have "campaign" in the name: `campaign-planner`, `edit-campaign`, `set-active-campaign` and `get-campaign-content`. Three mention images: `replace-image`, `generate-image` and `scrape-product-images`. Two mention themes: `get-email-themes` and `apply-theme`. The remaining three are `edit-text`, `get-enrichment` and `save-to-mailchimp`. All 12 belong to the Intuit Mailchimp plugin for Claude.